"Turn off the porch light" is a tiny request, but a smart-home assistant sends it to the Claude API alongside definitions for every device action it supports: thermostats, blinds, sprinklers, speakers and many more. The definitions dwarf the user's sentence, and the developer has started hand-picking subsets with keyword rules.

Many or heavy tool schemas are the case for tool search with `defer_loading`. The tools are deferred, and a search step brings in the ones a request needs, which lowers the input cost.

Size decides whether it pays. Under roughly 10K tokens of schemas, the search step is overhead rather than savings. The developer should total the schema tokens first. A starter version of the assistant with a few light switches would likely fall below that line and should keep its tools as they are.